**The train/test wall**

The train/test wall in the `/claude-api hillclimb` loop separates the train cases, which are read to propose changes to a Claude-powered app, from the held-out test cases. It is enforced at hand-off: the Analyze step passes along only the train files. It is not enforced by withholding test traces from disk, because the report and the final before/after pairs need those traces.